**Q: Any caps on plugin marketplaces or plugin size in Claude?**

There are for claude.ai chat and Cowork. You can add up to 25 marketplaces yourself, and that number is counted for your account in each organization. A single plugin can hold up to 5,000 files and 200 MB. The **Upload plugin** option, which installs a plugin from a zip of its folder, also accepts files no larger than 200 MB.

Claude Code works differently. Its installs are per machine, so no account limits apply to plugins in the terminal, the IDE extensions, or the desktop app's Code tab.